An error saying that the organization's policies do not allow an action can appear even for a feature that the Claude Code terminal listed at startup. In an organization on Claude for Enterprise with Zero Data Retention (ZDR) enabled, this is expected: what the client shows does not decide availability, because ZDR enforces its block on disabled features in the backend.